For one particular Claude API call, you might want the HTTP details along with Claude's text. The Anthropic Rust SDK, in beta, can return the status, the headers and the body together:

```rust
let response = client.messages().create(params).with_response().await?;
println!("{}", response.status());
println!("{:?}", response.headers());
println!("{}", response.into_body().text());
```

The message now sits inside the response value, so the code reaches it through `into_body()` before calling `text()`. What enables all of this is `with_response()`, chained onto the call ahead of `.await`.